**Allowing writes and denying reads by path**

To limit the files a Claude Code or Agent SDK agent touches without using containers, an operator can list the paths that may be written and, separately, the paths that must not be read. Writes work from an allowlist while reads work from a deny list. These paths go into JSON-based lists, alongside lists of domains for network access. On macOS the enforcement comes from `sandbox-exec`, and on Linux it comes from `bubblewrap`. The tool that applies the lists through those OS primitives is sandbox-runtime.